One company-held key encrypts the default Claude workspace at a garden-irrigation scheduling startup. The developer also counts on Anthropic's pushed notices to report when that same key breaks, and to report on a storage bucket.

This setup has a blind spot. With organization webhooks on the Claude API (beta, header `webhooks-2026-10-07`), the default workspace's customer-managed encryption key may be what encrypts an endpoint's name, description or signing secret. If it does and the key fails, every event might be missed until the key works again. That covers unrelated events such as `external_storage.failed`, and also the `external_key.failed` event that would have reported this key.

A silent endpoint is therefore no evidence of a healthy key. He adds alerts on `cmek_key_disabled`, `cmek_key_network_blocked` and `cmek_key_unreachable` from the Messages API, and catches up on missed events at a regular interval.